**Q: Can I poll Claude's usage endpoint to drive a live dashboard that reacts the moment token use spikes?**

That is not the intended use. The Usage & Cost Admin API, which covers `usage_report/messages` for token-level usage and `cost_report` for costs in USD, is designed for historical analysis rather than real-time monitoring. It suits work that looks back over a period: tracking consumption patterns, allocating expenses to teams or projects by workspace, measuring cache efficiency, and producing budget reports or executive summaries. The Claude Cookbook's examples follow that pattern by querying periods that end at midnight UTC of the current day and reach back several days. A dashboard of past days' usage and spending fits the API, while one that depends on instant figures does not.